Experimental features and new model capabilities can be used on the Claude API ahead of the point at which they join the standard API. The means of getting that early access is a beta header. A developer who wants server-side clearing of old tool results, for instance, supplies `context-management-2025-06-27`, the beta header required by the context editing feature of the Messages API.